# Self-check quiz: replying to tool calls in the Claude API

**1. A response arrives with `stop_reason` set to `tool_use`. Who runs the tool?**

Your code does. That stop reason, with `tool_use` content blocks, marks a client tool call, and you must execute the tool and send back the outcome. Responses differ for server tools, which Claude runs internally.

**2. Write the smallest successful reply for a weather lookup that returned "15 degrees".**

```json
{"role": "user", "content": [{"type": "tool_result", "tool_use_id": "toolu_01A09q90qw90lq917835lq9", "content": "15 degrees"}]}
```

**3. A tool succeeded but has nothing to say. Must you invent a message for it?**

No. The `content` field is optional, so this block is complete:

```json
{"type": "tool_result", "tool_use_id": "toolu_01A09q90qw90lq917835lq9"}
```

**4. Should the result of a browser use tab-management member include a screenshot and a caption?**

It should not. Those members return a `browser_state` block and nothing more. Other browser use results carry `text` and `image` blocks and may add a single `browser_state` block.

**5. One assistant turn holds a client tool call and a server tool call that has no result block yet. You reply with the `tool_result` followed by "Please keep it short." What happens?**

The extra text ends the turn early. If Claude called that server tool directly, the API answers with a 400 error whose message names the unresolved server tool. The reply should have contained only the `tool_result` blocks for the client tools.